**Model choice across the Claude family**

Choosing the right Claude model means evaluating three things across the model family: capability, speed, and cost. Model choice is a tradeoff lever on Claude Platform, which means that it exchanges cost for intelligence. Ordered from lowest to highest cost and capability, the newest models in Anthropic's cost-and-intelligence measurements are Claude Haiku 5.5, Claude Sonnet 5.5, Claude Opus 5.5, and Claude Fable 5.2, the frontier model. Anthropic's guide to this decision is titled "Choosing the right model."